**Timeline: what the Claude Enterprise plan offered and promised on September 10, 2024**

Anthropic's announcement of the Claude Enterprise plan placed some features in the present and others in the future. The entries below reflect what Anthropic said on that date.

**September 10, 2024.** Anthropic announced the Claude Enterprise plan, intended to help organizations securely collaborate with Claude using internal knowledge. Interested organizations were told to contact Anthropic's sales team to get started.

**The same day, in beta.** A native GitHub integration was available in beta to early Enterprise plan users. It let engineering teams sync GitHub repositories with Claude and then work alongside their codebase to iterate on new features, debug issues or onboard new engineers.

**"In the coming weeks."** Two administrative controls were promised on this schedule. Audit logs would let organizations trace system activities for security and compliance monitoring. System for Cross-domain Identity Management (SCIM) would automate user provisioning and access controls.

**"Later this year."** Anthropic planned to make the GitHub integration more broadly available later in 2024, beyond the early users who had the beta.

**In development.** Anthropic called GitHub the first of the native integrations it was building to connect Claude to customers' most important data sources. The aim it gave for these integrations was to let Claude provide more relevant and insightful assistance.